**Is anyone in the Model Context Protocol project actually working on how decisions get written down? It's hard to tell what was decided and who signed off.**

Yes. The MCP Governance Working Group, the group that refines and documents the project's governance processes, lists this among the active work items in its charter. The item is titled "Decision-recording convention: what is decided, who ratifies, where". Sarah Novotny, the group's interim Lead, is its champion, and the target date is 2027-01-31. The charter gives its status as Planning, so the convention is listed as intended work and is not yet described as adopted. Of the six work items in the charter, this one has the earliest target date.